**My assumption is that I only need TRES Finance's ERP Pre-Sync report when I've changed my mapping rules. Can I skip it otherwise?**

That assumption goes against the guidance in the report catalog of the tres-report-advisor skill (TRES Finance plugin for Claude Code), whose note on ERP Pre-Sync reads: "Always review this before syncing to catch missing accounts and wrong mappings." Testing rules before a sync is one of four listed uses. The others are a pre-sync review that finds misconfigured transactions, locating transactions that have no chart-of-accounts (COA) rules and therefore lack an account mapping, and verifying debits and credits. The report's API type is `PRE_SYNC_JOURNAL`.